Omar is reviewing a pull request that makes his team's agent send an identical system prompt from every machine. He asks whether Claude loses any information and whether the change has a downside.

The change enables `excludeDynamicSections` (`exclude_dynamic_sections` in Python) on the `claude_code` preset, the Claude Code CLI's system prompt, in the Claude Agent SDK. It requires TypeScript SDK v0.2.98 or Python SDK v0.1.58 or later.

The text that leaves the system prompt still reaches Claude, but in a user message. It is at least the auto memory directory's location, and often the whole auto memory section. Instructions in a user message carry marginally less weight than the same text in the system prompt, so Claude may follow its auto memory guidance less consistently.

Omar should approve the option when reusing the prompt cache across sessions matters more to the team than that consistency, and leave it off otherwise.